Matching on a claim that the token lacks makes an Anthropic federation rule fail every time, whatever value the rule expects. Azure workloads using Workload Identity Federation with the Claude API can hit this through token versions. Consider a rule that looks for the client ID in `azp` while the Microsoft Entra token presented is v1.0. The rule never passes, because a v1.0 token keeps the client ID under another claim name, `appid`.